A team embedding Anthropic Sandbox Runtime (srt) in its Linux agent platform compiled one of the sandbox's low-level pieces itself months ago. After upgrading the npm package, a security engineer tests whether a sandboxed command can still run `unshare -r`, and it can.

The likely cause is the seccomp helper, the component that filters system calls. In the release that added the namespace limit, the helper refuses calls such as `unshare` with the user-namespace flag, so a command cannot remove the read-only mounts behind write denies. A helper built before that release, such as an embedder's own supplied through `seccomp.applyPath` or `seccomp.argv0`, imposes no limit, and srt gives no warning about it.

The fix is to rebuild the helper from the current release's `vendor/seccomp-src` directory.